The Microsoft 365 connector for Claude retrieves documents and other content from a work or school account only during active queries. Each request creates a fresh data flow that is cleaned up after the response is returned. Two things outlast that cleanup: tool call results that are part of stored chats are retained, and a copy of a file that Claude has saved is not removed. Saving copies is rolling out gradually and isn't available to every organization.